The review of older prompts and harnesses for Claude Fable 5.2 has seven items: standing instructions to delegate, token budgets shown to the model, harness code that edits earlier turns, "treat that answer as done" lines, instructions to think less, style rules for writing, and built-up rules, notes, and memories. A harness here is the application code around the model. The review matters because, in Anthropic's testing, some instructions and interventions made for earlier models increased cost, produced side effects, or had no effect anymore.